Obinna, a game developer, reviews logs from an old workstation image. Long coding sessions there hit 401 errors, ran on for a while, and then hit 401 errors again, even though he had supplied a long-lived token through an environment variable.

The pattern fits earlier Claude Code behavior with `CLAUDE_CODE_OAUTH_TOKEN`. Before v2.1.225, Claude Code could replace the variable's value mid-session with the short-lived access token from a stored login. Once that short-lived token expired, the session failed with 401 errors again.

From v2.1.225, Claude Code keeps sending the value that was set, even after a request fails with a 401, and doesn't switch to the stored login's token. Obinna should note which version the image runs. When the token itself has expired or been revoked, he generates a new one with `claude setup-token` and restarts, or unsets the variable and runs `/login`.